**Glossary: five terms you meet after accepting the EFS terms on Claude Platform**

**Enterprise Frontier Safeguards (EFS).** A beta form of Zero Data Retention (ZDR) for eligible organizations that use Claude's most capable models, such as Claude Fable 5.2. It asks two things of your organization: storage in your own cloud account and a team that handles Safety Cases. EFS is not HIPAA-eligible and a Business Associate Agreement doesn't cover it, so never send protected health information (PHI) to an EFS workspace.

**Customer-owned storage.** The bucket in your cloud account that receives Sealed Safety Data, meaning prompts, responses, and model reasoning encrypted in Anthropic's format. Your team can't read that data, even though the bucket is yours.

**Safety Case.** A case flagged by automated safety monitoring. Under EFS, Anthropic sends it to your organization, and your people receive it, investigate it, and respond.

**Enterprise Data Controls.** A pair of options for Anthropic-managed storage: use a customer-managed key, or turn off Anthropic Human Review. Choosing either can turn on Access Transparency. On Claude Platform there is no second agreement to accept, because the EFS and Enterprise Data Controls terms are one set that grants both. Accepting them gives EFS access only to organizations that don't process PHI.

**Customer-managed key.** An encryption key that you hold in your own key management service. It isn't tied to one storage model. With EFS, your own key is the recommended choice, and an Anthropic-managed key is the alternative. With Anthropic-managed storage, you get the customer-managed key through Enterprise Data Controls. A workspace on Anthropic-managed storage is still not on EFS, since Anthropic stores encrypted copies of its prompts and responses.